**Creating an environment in the Claude API (beta)**

An environment in the Claude API is a named resource that holds a configuration. A client creates one with the beta Create Environment endpoint by sending a `POST` request to `/v1/environments`. The body has a single required parameter, `name`. The other four parameters, `config`, `description`, `metadata` and `scope`, can all be omitted.

The `config` parameter takes one of two forms, which are told apart by their `type` field. Setting `"type": "cloud"` describes an Anthropic Cloud environment, and this form has two further optional fields: `networking` for the network policy and `packages` for the software to install. Setting `"type": "self_hosted"` describes a self-hosted environment. That form consists of the `type` field and nothing else:

```json
{"name": "build-runners", "config": {"type": "self_hosted"}}
```

Three headers are defined for the endpoint, and each is optional. They are `anthropic-version`, `anthropic-workspace-id` and `anthropic-beta`. The last is an array that names the beta version or versions the caller wants to use, and Anthropic's example request gives it the value `managed-agents-2026-04-01`.

Whichever form of `config` was sent, the response is the same kind of resource. The endpoint returns a `BetaEnvironment` object, which represents cloud and self-hosted environments alike. Its `type` is always `"environment"`, and its `id` is an identifier that looks like `env_...`. The object also reports the `name`, the `metadata` and the `config`, along with a `description` that is null if none was set. A `scope` field, which is optional in the response, reports the visibility of the environment.